**An environment without zoom support**

A desktop environment that cannot capture close-up region images should not leave the `zoom` action on and answer it with errors. Since all 17 member tools start out enabled, the application needs to turn it off explicitly. Any call that still arrives for a withheld or unimplemented member gets a `tool_result` marked `is_error: true`. The switch itself sits in the toolset entry in `tools`:

```json
"configs": { "zoom": { "enabled": false } }
```

This is the `configs` parameter of `computer_toolset_20260801`, Claude's computer use toolset on the Claude API.